An operations engineer at an inventory-forecasting company built a report of customers still awaiting approval. The report scans logs for 400 errors with the code `storage_not_approved` and assumes that any customer without such an error is cleared.

That assumption is unsafe for a platform offering Enterprise Frontier Safeguards (EFS) to its customers on Claude Platform. In a workspace with EFS on, some requests from an unapproved user profile might not be refused, so approval errors should not be used to find unapproved profiles. A customer whose requests succeed can be missing from the report while still unapproved.

Those unrefused requests still fall under EFS, and the workspace's bucket holds their safety data.

The engineer can look at each customer's EFS status, `programs.efs` (C# and Go: `Programs.Efs`), by retrieving the individual user profile.